Slow shell commands hold up an agent on the Claude Messages API when they go through the bash tool, since Claude gets none of a turn's ordinary tool results until the slowest call returns. Marking the bash result as still running isn't allowed: bash is an Anthropic-schema client tool, and calls to such tools can't be async. Moving the slow commands into a custom tool that the request defines solves it. Calls to that tool qualify for async tools on Claude Opus 4.8 and newer models.